**Where `tool_result` goes in a continuation message**

`tool_result` blocks open the `user` message that asks Claude to continue an unfinished turn without a token. Under Resumable Messages, a Claude Platform beta, each `tool_use` block in the turn needs one, with skipped calls as the exception. Refusals change what the blocks contain. If the turn stopped on a refusal, don't execute the tool calls, and answer them with error results.